A startup founder regards a customer's data addendum as routine paperwork and asks why the tool he uses to review it pauses when he moves to sign.

He is using the dpa-review skill from the privacy-legal plugin in Anthropic's claude-for-legal repository. For users whose configured Role is Non-lawyer, the skill has a signing gate, and the gate's message explains the pause. A DPA is a Data Processing Agreement, and the message begins: "Signing a DPA is a legal act — it binds the company to specific data-protection obligations that flow to regulators and data subjects."

The obligations therefore reach past the counterparty to regulators and to the people whose data is processed. The message then asks whether he has reviewed the agreement with an attorney, and the skill tells Claude not to proceed without an explicit yes.